A local history society wants an assistant for a digitization project that will run for months. It has to read scanned parish maps and photographs, piece together who owned which farm, work through many steps without constant supervision, and keep track of earlier findings. The volunteer developer wonders whether Claude Opus 4.8 suits such a mix.

The requirements line up with the four areas where Claude Opus 4.8 has particular strengths. Long-horizon agentic work, meaning extended jobs in which the model acts over many steps, matches the box-by-box processing. Knowledge work matches the ownership research. Vision matches the maps and photographs, and memory tasks match keeping track of what was found earlier.

For agentic use cases like this one, the suggested starting point for the effort parameter, which trades token spend for intelligence, is `xhigh`.